**I've refactored plenty of legacy code. My gut says a COBOL migration is a different kind of job altogether. Fair?**

Yes, and Anthropic's article on COBOL modernization says the difference is fundamental. Typical refactoring updates familiar code to use better patterns. With COBOL, a team is reverse engineering business logic, untangling dependencies that evolved over decades, and translating institutional knowledge that now exists only in the code itself. Anthropic describes what that used to take: armies of consultants spending years mapping workflows. The resulting timelines were long and the costs high enough that few organizations were willing to take the work on.